**Who ran a Cowork session on a third-party deployment?**

A search for `user.email`, `user.account_id`, `user.account_uuid` or `organization.id` finds nothing in Cowork OpenTelemetry data from a third-party deployment, because only first-party deployments include those four fields. The identity of the signed-in user is exported in a different place there: the `enduser.id` resource attribute. The operating-system login name is also available, on every kind of deployment, as part of OpenTelemetry's standard process metadata under the resource attribute `process.owner`.